**Selecting a child organization with `organization_id`**

`organization_id` is a query parameter of List Plugin Versions in Anthropic's Plugins API (Claude Enterprise organizations only). With a `read:org_audit` or `read:compliance_org_data` key that was created for all of a parent organization's linked organizations, it names a child organization of that parent to read instead of the organization the key was created in. The value is either the organization's UUID or its ID prefixed `org_`.